**Files or downloads the validator couldn’t inspect: size and count limits**

**Files or downloads the validator couldn’t inspect** is the finding that the Claude plugin directory's validation gives when a plugin folder exceeds its file limits. Two limits on size and number lead to it: every file that isn't an image or a font should stay under 256 KiB, and the plugin should have 512 files or fewer. The result is a hold, so the version goes to a reviewer.